Working with local files or with other applications still called for the Claude desktop app as of August 26, 2026, even after Anthropic's browser product became generally available. At that date the product also had no support yet for mobile or for Chromium browsers other than Chrome. Enterprise admins can restrict it to approved domains and manage it through Organization Settings. The product is Claude in Chrome, and users get it from the Chrome Web Store.